The cold-start interview in Anthropic's `litigation-legal` plugin, run with `/litigation-legal:cold-start-interview` to write the house practice profile, offers sensible defaults at each step. One example is a 3×3 severity-likelihood grid. Everything stays freeform-editable. For counsel who have no written framework yet, the plugin's README says the interview "is the thing that forces the articulation."